New API endpoints or public functions that the assistant has just added without docstrings are one reason to dispatch an agent that writes docs, and a user's request for documentation of a specific function, endpoint or module is another. In the plugin-dev agent triggering guide these are the "Proactive docs for new API surface" and "Explicit doc request" scenarios of the documentation agent template, which is aimed at writing or improving code documentation, APIs especially. Its frontmatter line is:

```yaml
description: Use this agent when you need to write or improve documentation for code, especially APIs. Typical triggers include the user asking for docs on a specific function or endpoint, and proactive documentation generation after the assistant adds new API surface. See "When to invoke" in the agent body.
```